**Q: My parser treats `agent.model` as a plain string and breaks on Managed Agents sessions. What shape is it, and how are MCP servers listed?**

In the example response of the Claude API's beta Get Session endpoint (`GET /v1/sessions/{session_id}`), `agent.model` is an object, and the model name sits in its `id` field next to `effort`, `inference_geo` and `speed`. MCP servers appear as an array whose entries have `name`, `type` and `url`:

```json
"mcp_servers": [
  {
    "name": "example-mcp",
    "type": "url",
    "url": "https://example-server.modelcontextprotocol.io/sse"
  }
],
"model": {
  "id": "claude-opus-5-5",
  "effort": {
    "type": "low"
  },
  "inference_geo": "inference_geo",
  "speed": "standard"
}
```

Note that `effort` is nested too, with the level under `type`. Read `agent.model.id` to get `claude-opus-5-5`.